**Q: I'm looking at a role session in AWS CloudTrail and suspect the Claude Code agent proxy started it. Can I line it up with something on Anthropic's side?**

Yes, through the Compliance API's `ccr_agent_proxy_anthropic_oidc_token_exchanged` activity, which records the proxy exchanging a minted identity token for short-lived cloud credentials. When the event's `target` is "aws", two fields describe the AWS side. `role_arn` is the IAM role the token was exchanged for, e.g. "arn:aws:iam::123456789012:role/example-role". `role_session_name` is the role session name the temporary credentials were issued under, and it matches the session name recorded in your organization's own CloudTrail log.

Fetch the events from `GET /v1/compliance/activities` and compare `role_session_name` with the CloudTrail session name. Both fields are empty for other targets, such as "gcp".